**I'd love to highlight the exact passage Claude relied on from a fetched article. Does the response tell me where in the page it is?**

It does, once you enable `"citations": {"enabled": true}` on the Claude API's web fetch tool. Text blocks that cite a passage then include a `citations` array. For a fetched text document, each entry has the type `char_location`:

```json
{
  "text": "the main argument presented is that artificial intelligence will transform healthcare",
  "type": "text",
  "citations": [
    {
      "type": "char_location",
      "document_index": 0,
      "document_title": "Article Title",
      "start_char_index": 1234,
      "end_char_index": 1456,
      "cited_text": "Artificial intelligence is poised to revolutionize healthcare delivery..."
    }
  ]
}
```

`document_index` and `document_title` identify the document, `start_char_index` and `end_char_index` give the character positions, and `cited_text` contains the quoted passage.